**I'm new to all this and job board filters always trip me up. If I add Dice to Claude, can I just describe the job I'm after in my own words?**

You can. The Dice integration in the Claude Marketplace is built around natural language search of Dice's active tech jobs. You start by asking conversationally for what you want, for instance a cybersecurity role. From there you refine your criteria through chat, adding or changing requirements in follow-up messages, and you navigate to real job opportunities. The Dice listing presents this approach as a way to "skip the complexity of traditional job board filters" and to narrow down a job search within Claude.